The 25 required charts in Task 4 (Chart Generation) of the initiating-coverage skill, from Anthropic's anthropics/financial-services repository, are organized by the part of the report that they serve. Investment Summary gets 1 chart, Financial Performance gets 6, Company 101 gets 7, Competitive & Market gets 2, Scenario Analysis gets 2, and Valuation gets 7. Each chart has a specific purpose in Task 5, Report Assembly.